**Where's the refresh timestamp in the C# SDK, and can I diff it per page?**

*I plan to abort a paginated export of a Usage and Cost Analytics API project report if the timestamp moves between pages.*

In C#, as in Go, the field is `DataRefreshedAt`, and each response has one beside `Data`. The base names are `data_refreshed_at` and `data`; Java and PHP use `dataRefreshedAt`.

Your abort check would never trigger, though. Every page of a report repeats the first page's timestamp, so the value doesn't show a change between pages, even though results can change there. It does help across separate requests: if a grouped report and its total carry different timestamps, the data was refreshed between them. Reports by project and project tag are in beta (header `analytics-usage-cost-2026-08-24`).